Notes that stay on the user's computer as a plain file and are never sent to Claude: that is how one Claude marketplace plugin describes the storage of its notepad for Claude Code sessions. The listing's own wording is "saved as a plain file on your computer and never sent to Claude". This description belongs to Session Notes, whose notepad is reached with the `/notes` command.